**Why a work item span appears at the top of a trace**

A span for a self-hosted sandbox work item can be parentless for two reasons. Either the application had no current OpenTelemetry span when the Anthropic SDK's environment worker or work poller (the helpers that claim work items) got the item, or the item was handled in the CLI command `ant beta:worker poll`, where the span is a root span. When an application span is current at that moment, it becomes the parent of `anthropic.environment.work`.